The BWG Global Research plugin for Claude gives investors direct access to BWG's proprietary primary research, according to the company's listing in the Claude Marketplace. BWG says that this access comes "through the AI tools they already use and have customized." The claim is BWG's own description of its plugin, which names investors as the audience and primary research as the material on offer.